**`ClearAt` and `OutputConfig` in the Claude API Go SDK v2**

`ClearAt` and `OutputConfig` were fields of `BetaMessageParam`, the beta request message type, in v1 of the Go SDK. In v2, the first major version to use API version `2026-10-21`, they are fields of `BetaSystemMessageParam`, the type for a beta system message. The related names changed with the move: the `BetaMessageParamClearAt` type and its constants now have names that start with `BetaSystemMessageParamClearAt`.